**How much of the Claude API federation procedure is vendor-specific if our SPIFFE issuer isn't SPIRE?**

Two parts come from your vendor's own documentation: configuring the OIDC discovery endpoint, and setting up how workloads retrieve JWT-SVIDs (SPIFFE identities as signed JWTs).

The token claims are mostly shared. `sub` is the workload's SPIFFE ID and `aud` is supplied by the caller at fetch time, so both are the same across implementations. Anthropic additionally requires `iss` and `iat`, which the JWT-SVID spec does not mandate, so configure your issuer to populate them.

With those claims present, the remaining Workload Identity Federation steps apply to your issuer unchanged: configuring Anthropic, acquiring and using the token, and scoping the federation rule.